Cookie signing in an in-meeting Zoom App needs a random string, and the app's redirect address is its server URL followed by the `/auth` path. The partner-built Zoom plugin's in-meeting apps guide, found in the anthropics/knowledge-work-plugins repository, assigns each value to an environment variable. The random string is stored as `SESSION_SECRET`, and the server URL plus `/auth` is stored as `ZOOM_APP_REDIRECT_URI`.